**Q: Since Bedrock customers go to AWS for EFS, I take it Google-managed Claude customers go to Google?**

The pattern doesn't carry over. You're right about Amazon Bedrock: there, access to Enterprise Frontier Safeguards (EFS) comes through AWS. On Claude Models on Google Cloud (Google managed), however, you get access through your Anthropic account team.

EFS is in beta on its way to you by either route. It provides Zero Data Retention to eligible organizations that use Claude's most capable models, with Sealed Safety Data written to storage that the customer owns.